# Office hours: "Do I need a new package for agent memory on Amazon Bedrock?"

A developer whose team already called Claude in Amazon Bedrock (`bedrock-mantle`) wanted to add memory stores from the Claude Managed Agents beta on Amazon Bedrock. These were the questions and answers.

**Is there another package to install?** No. The SDK packages already in use include the client, so upgrading with the package manager, or installing the latest version, is enough. It is a different client from the `bedrock-mantle` one, however, and the bearer tokens and model IDs from that integration don't work with Claude Managed Agents.

**Are memory stores supported there?** Yes. They are one of three resources that the SDK supports on Amazon Bedrock, next to agents and sessions.

**What is the path on the client?**

| SDK | Memory stores |
| --- | --- |
| Python | `client.beta.memory_stores` |
| TypeScript | `client.beta.memoryStores` |
| C# | `client.Beta.MemoryStores` |
| Go | `client.Beta.Bedrock.MemoryStores` |
| Java | `client.beta().bedrock().memoryStores()` |
| PHP | `$client->beta->memoryStores` |

**How does one see which fields a request takes?** The three resources have their own parameter types, and those types show the fields. Agent creation is a good illustration. Its type is called `BedrockAgentCreateParams`. Java places it at `com.anthropic.models.beta.bedrock.agents.BedrockAgentCreateParams`, and C# at `Anthropic.Models.Beta.Bedrock.Agents.BedrockAgentCreateParams`.

**A search for that name in the Go code found nothing. Why?** Go names the agent creation type `anthropic.BetaBedrockAgentNewParams`, with `New` where C# and Java have `Create` and with `Beta` at the front.